The README of the Claude Code config in Anthropic's GitHub repository anthropics/cwc-long-running-agents offers a minimal starting point for the results file that its verify gate hook guards. Each feature is a key whose `passes` value begins as `false`, so everything starts out failing. The names `feature-1` and `feature-2` are placeholders.

```json
{ "feature-1": { "passes": false }, "feature-2": { "passes": false } }
```